**Leaving `eager_input_streaming` off a tool is the same as writing `false`, correct?**

Usually, but one case separates them. This optional field on a user-defined tool in the Claude API selects between fine-grained streaming (input sent as generated, unvalidated) and buffered streaming (each parameter value buffered and validated first). There are three states:

- `true` gives the tool fine-grained streaming.
- An explicit `false` gives the tool buffered streaming, even when the request sends the beta header named below.
- Unset gives buffered streaming, unless the request sends the `fine-grained-tool-streaming-2025-05-14` beta header. That header switches fine-grained streaming on for tools that leave the field unset.

So omission and `false` behave alike only on requests without the header. If the header might be present and a tool must stay buffered, write `false`.